An agent has to read web pages to do its job, so some content must cross from browser to agent: page text, downloads, and screenshots when they are used. Anthropic gives this as the reason for adding further checks, along with the prompt-injection safeguards described in its browser-use research. Site code and cookies, by contrast, remain on the browser's own machine, out of the agent's memory and connected apps, and no agent command can read cookies out. This split describes the browser in Claude Duet.